The response size limit for Claude connector file transfers, which run on the experimental `io.modelcontextprotocol/files` MCP extension, applies to three kinds of MCP server response: one that finishes an upload, one that asks Claude to send a file, and one that returns a file. Each must be under 1,000,000 bytes, with room to spare, or Claude can refuse it. The file itself is excluded from the count, because the bytes at an upload or download target aren't part of the measured response.